**I figured paid Claude subscriptions got zero retention and only the free tier didn't. Am I wrong?**

Yes. Paying for a plan doesn't change this. Claude Free, Pro, Max, and Ultra are all consumer products, and all four are excluded from Legacy zero data retention (Legacy ZDR), the arrangement where Anthropic does not store prompts or responses at rest after the API response is returned, except to comply with law or combat misuse.

The exclusion holds whichever client you use on those plans: Claude's web, desktop, or mobile apps, or Claude Code. For Claude Code, Legacy ZDR applies when it runs with API keys from a Commercial organization, one under Anthropic's Commercial Terms of Service.